The Fireflies connector lets Claude do more than read a user's Fireflies meetings; it also lets Claude act on them. Claude can share a meeting or remove access to it, move it to a channel, and change its privacy or its title. It can clip a soundbite from a meeting, and it can bring in a transcript from another app.